The summary line is what a Claude eval runner prints after running the app on its test inputs and grading the outputs. It contains two things together: the headline score and a confidence interval for that score. The interval lets a developer judge whether a result reflects a real signal or just noise.